A backend developer knows what she wants to test: what happens to checkout when the inventory service slows down. She has never written the formal definition for such a test and would like to just describe it. With the Steadybit connector, Claude can draft a new chaos experiment from her plain-language description. It can first search and read the experiment designs already in her Steadybit tenant, in case a teammate built something similar. If her organization keeps its own templates, Claude can create the experiment from one of those instead. Once a design exists, Claude can start a run, and it can cancel a run too. Starting an experiment is marked destructive, so, according to the listing, Claude asks before injecting the fault.